An online ceramics instructor says that students cannot make out fine glaze detail during demonstrations. The contractor who built her class page wants to offer a high-definition picture and asks what has to change before requesting one.

The change belongs in initialization. According to the rendering guide in the Zoom plugin, a partner-built Claude plugin in Anthropic's `knowledge-work-plugins` repository, HD video (720P/1080P) in the Zoom Video SDK for Web requires WebRTC mode. It is enabled with the `webrtc` option when the client is initialized:

```javascript
await client.init('en-US', 'Global', {
  patchJsMedia: true,
  webrtc: true,  // Required for HD video
});

// Now you can use higher qualities
const element = await stream.attachVideo(userId, VideoQuality.Video_720P);
```

With `webrtc: true` set, the contractor can pass the higher quality levels to `attachVideo()`. Before using `VideoQuality.Video_1080P`, the guide also checks device support with `stream.isSupportHDVideo()`.